**Q: I'm in-house. I assume I don't have to choose a matter before the employment-legal `policy-drafting` skill drafts something?**

Correct by default. This skill from Anthropic's claude-for-legal repository tells Claude to check `## Matter workspaces` in the practice-level CLAUDE.md. If `Enabled` is `✗`, the default for in-house users, it uses practice-level context only.

With workspaces enabled and no active matter, Claude asks which matter the work is for, and the user either says `practice-level` or runs:

```
/employment-legal:matter-workspace switch <slug>
```

Claude then loads the active matter's `matter.md` for context and overrides, and writes outputs to:

```
~/.claude/plugins/config/claude-for-legal/employment-legal/matters/<matter-slug>/
```

It is told never to read another matter's files unless `Cross-matter context` is `on`.